Priya runs the on-call rotation for a weather app. Her dashboards follow a user's request through several services, but the trail goes cold once the app asks an outside server to run a tool. She wants that call linked to the same trace.

The Model Context Protocol (MCP) specification, version 2026-07-28, supports OpenTelemetry trace context for this. The client puts `traceparent` inside `params._meta`, the metadata object, beside the protocol fields. The key needs no prefix, and its value MUST follow the W3C Trace Context format. This non-normative example shows a `tools/call` request:

```json
{
  "jsonrpc": "2.0",
  "id": 2,
  "method": "tools/call",
  "params": {
    "name": "get_weather",
    "arguments": {
      "location": "New York"
    },
    "_meta": {
      "io.modelcontextprotocol/protocolVersion": "2026-07-28",
      "io.modelcontextprotocol/clientInfo": {
        "name": "ExampleClient",
        "version": "1.0.0"
      },
      "io.modelcontextprotocol/clientCapabilities": {},
      "traceparent": "00-0af7651916cd43dd8448eb211c80319c-00f067aa0ba902b7-01"
    }
  }
}
```

The `protocolVersion` and `clientCapabilities` keys are required on every request.